**Why Claude sees only part of a failing command's log in Claude Code**

When a build or test run fails with a long log, Claude doesn't receive all of it and isn't handed a file to search. What arrives is an excerpt of about 10,000 characters made of a head and a tail, while shorter failure output is passed along inline as is. This is the Bash tool's output limit for a failure in Claude Code, which is smaller than the roughly 30,000 characters allowed by default for a valid result.